To change how people worked with Claude, Canto used several channels, according to CEO Wain Kellum in Anthropic's customer story. Each manager was asked to cover Claude in weekly one-on-one meetings (1:1s), and AI goal setting became part of the performance cycle that runs twice a year. Weekly enablement, live share-outs, and a Slack community for trading AI learnings, successes, and failures came from a People team program named AI FYI.